When Fin, the AI support agent for Claude, fails to resolve a problem for a regular member of a Team plan or a Console organization, that member has no direct line to a human specialist. Escalation runs through someone else on the account, who contacts Anthropic for them. The roles able to do this are Primary Owner, Owner and Console Admin, while Team plan non-owners and Console non-Admins chat with Fin only.